**Capacity planning: what constrains a bulk document migration?**

*We're moving tens of thousands of small files into the Claude Files API, then listing and pruning them. Do I budget dollars or time?*

Budget time. All five Files API operations are free: uploading, downloading, listing, getting file metadata and deleting. What limits your pace is the rate limit of approximately 500 requests per minute on file-related API calls, so your migration script should throttle itself to about that rate. At that pace, 30,000 calls take roughly an hour.

If you need to go faster, contact sales@anthropic.com to request a higher limit. Charges begin when file content is used in Messages requests, where it is priced as input tokens.